Public Holdings, the connector that brings a Public investment portfolio into Claude, lists several tools for options. They include `get_option_chain`, `get_option_expirations`, `get_option_greek` and `get_option_greeks`, the last two being separate tools whose names differ only by a final "s". The connector also has a tool named `get_strategy_quote`.